**My Claude SDK tool runner already has a compaction edit in `context_management`. I figured I could also trigger a manual compaction now and then. Fine?**

No, pick one kind of compaction per runner. On-demand compaction (beta `compact-2026-09-04`) is the kind your application triggers, for example with `compact_before_next_turn()` in Python, and Claude answers with a summary block. The Claude API doesn't accept `compaction` and `context_management` together on one request, so the runner omits `context_management` when it assembles the compaction request from its own parameters.

That omission doesn't let you mix the two approaches. As long as `context_management` holds a compaction edit, the runner is unable to compact on demand. The field is spelled `contextManagement` in Java and PHP, and `ContextManagement` in C# and Go.